Leila is about to click through the setup screens so her company's servers can run Claude Code tasks. She plans to hurry past the credentials and look them up next week, when her teammate deploys the machines. She also expects to issue one password per machine.

Both plans need adjusting. In Claude Code self-hosted environments, a public beta on Team and Enterprise plans that is off by default, runners (the processes that execute cloud sessions on your hosts) authenticate and register using the environment secret. It is a single shared credential for the whole environment, so every runner in that group uses the same value.

The secret is shown only once, when the environment is created, so Leila should copy and save it at that moment. In the admin UI it carries a different label: **environment key**.